# How to order Zoom Video SDK calls in a React Native app

This how-to follows the call sequence given by the video-sdk skill of the Zoom plugin, a partner-built Claude plugin for Zoom integrations that lives in Anthropic's knowledge-work-plugins GitHub repository. The sequence applies to a React Native app built on the Zoom Video SDK, and it runs in this order:

1. `initSdk`
2. `addListener(EventType...)`
3. `joinSession(joinConfig)`
4. helper operations
5. `leaveSession`
6. cleanup

**Start with initialization.** Call `initSdk` before anything else in the sequence.

**Register listeners next.** Use `addListener(EventType...)` to register the SDK event listeners. The skill's recommended position for this call is between `initSdk` and `joinSession(joinConfig)`, which means that listeners are added before the app joins a session.

**Join, then work through helpers.** Call `joinSession(joinConfig)` once the listeners are registered. Helper operations follow the join; helpers are how the app drives media and features in the session.

**Let events update the app.** The skill recommends that the app react to event callbacks in order to update its UI and session state. The listeners for those SDK events are the ones registered in the second call.

**Finish in two moves.** According to the skill, the integration ends with a call to `leaveSession`, followed by cleanup of SDK resources. Leaving the session comes first, and cleanup is the last entry in the sequence.